**Worked example: turning an MCP tool result into a `tool_result` block (Rust)**

Suppose Claude has asked a Rust client to run a tool on a Model Context Protocol (MCP) server, and the call has completed. The Rust client in the "Build an MCP client" tutorial (docs version 2026-07-28) converts the server's `tool_result` value into a block for Claude in four steps. In the code, `name` and `id` come from Claude's `tool_use` block.

```rust
self.validate_tool_output(name, &tool_result)?;

let mut payload = tool_result
    .content
    .iter()
    .filter_map(|block| block.as_text().map(|text| text.text.as_str()))
    .collect::<Vec<_>>()
    .join("\n");

if payload.is_empty() {
    if let Some(structured) = &tool_result.structured_content {
        payload = structured.to_string();
    }
}

tool_results.push(json!({
    "type": "tool_result",
    "tool_use_id": id,
    "content": payload,
    "is_error": tool_result.is_error.unwrap_or(false),
}));
```

The first line checks the result against the tool's output schema before anything is forwarded. Next, the client filters `content`, a list that can hold several block types, down to its text blocks. The third step supplies a fallback, and the last builds the block.

Consider a result with two text blocks, "first" and "second", plus one block of another type. The payload becomes "first", a newline, and "second". The non-text block is not sent.

Now consider a result with no text blocks and `structured_content` equal to `[1,2,3]`. A structured result SHOULD also carry its serialized JSON in a text block, but a SHOULD is not a guarantee. The client serializes the structured value itself, so Claude receives that JSON as a string and not an empty result.

In both cases `is_error` copies the flag from the MCP result, and it is `false` when the server left the flag unset.